A Claude Enterprise member who was placed in an incident-responders group should stay there only while the incident is open. When the incident management system marks it closed, the rollback includes ending that membership, alongside restoring any spend limit that was raised. Removal needs the ID of the RBAC group and the ID of the user, and both go into the path of a `DELETE` request:

```
DELETE /v1/organizations/rbac_groups/{rbac_group_id}/members/{user_id}
```